Ten names were all that the developer at a dental-booking startup wanted for a quick sanity check, yet her Python script printed all forty-odd people in the company's Anthropic organization.

The script was behaving as designed. The Admin API, the part of Claude Platform that manages an organization's members, workspaces and keys, is exposed in Python SDK releases from August 26, 2026 on under `client.beta.organization`. Its member list returns an iterator that fetches more pages by itself, and `limit` is the page size, not a total.

```python
for i, user in enumerate(client.beta.organization.users.list(limit=10)):
    if i == 10:
        break
    print(f"{user.id}: {user.email} ({user.role})")
```

To stop at ten, she ends the loop herself, as above. To see everyone, she removes the `break` check and lets the iterator run. The default client reads an Admin API key (`sk-ant-admin...`) from `ANTHROPIC_API_KEY`.